# Worked example: a private `url` marketplace on an inference gateway

Acme IT runs Claude Desktop on 3P and serves its plugin catalog, `marketplace.json`, from the origin of its inference gateway.

**Access.** Acme wants only signed-in members to read the catalog, so it sets the entry's `credentialKind` to `"inferenceCredential"`. Claude Desktop sends the gateway the same `Authorization` bearer as for inference, and no extra credential is needed. An API key sent as `x-api-key` would not work. The only other origin that receives a credential under this value is the bootstrap server, which gets the bootstrap sign-in token or the `bootstrapHeaders` and `bootstrapHeadersHelper` headers. A device with no credential to send makes no request, and its diagnostic report explains why.

**A release.** For a new `expense-policy` version, Acme publishes the archive and then edits its `url` and `sha256` in `marketplace.json`. The marketplace is unpinned, so that completes the release. Devices request the file at most once every 10 seconds per marketplace, and after the change each downloads the archives for the plugins it uses. Devices older than Claude Desktop 19.39161.0 download all listed archives.

**If Acme pinned it.** Each release would also require a new `manifestSha256` and a configuration deployment. On Claude Desktop 19.39161.0 or later, users holding a `manifestSha256` that doesn't match the file couldn't add plugins from the marketplace in the meantime.

**Withdrawing the plugin.** Acme later takes `expense-policy` out of `marketplace.json`. On Claude Desktop 19.28495.1 or later, sessions in the Claude tab stop loading it once the device fetches the new file, and they load it again if Acme relists it. An older device stops loading it when it updates to that version.

**Retiring the catalog.** Acme deletes the configuration entry. At the next sync, Claude Desktop unregisters the marketplace and uninstalls its plugins.